`provider_middleware` is where platform-specific handling is expected to run from in a client of the Anthropic SDK for Ruby. The repository's own rules in REVIEW.md of anthropics/anthropic-sdk-ruby have reviewers report as Important any request rewriting, signing or response decoding for one platform that does not run from that client's `provider_middleware`. In that file, a middleware is an object with `#call(req, nxt)`.